**So I've got a notes folder I want fully gated, and a reports folder where I only care about writes. How would I set up Claude Code's sandbox to ask me about each?**

Use `sandbox.filesystem.ask` (Claude Code v2.1.354 or later) in your user settings, `~/.claude/settings.json`:

```json
{
  "sandbox": {
    "filesystem": {
      "ask": [
        "~/Notes",
        { "path": "~/Reports", "access": "write", "yesLasts": "session" }
      ]
    }
  }
}
```

The plain string blocks sandboxed commands from accessing `~/Notes` until you allow it. The object blocks only writes to `~/Reports`, thanks to `"access": "write"`, again until you allow that path. Its `"yesLasts": "session"` field removes the choice to save that approval for later sessions.